Why might a per-request reasoning hint have no effect on Claude's effort level? In the beta Swift package Claude for Foundation Models, a level pinned on the model object outranks the hints from Apple's framework on every request. At the other extreme, a request that carries no effort gets the chosen model's own default from the Claude API, and that default is not uniform across models. The overriding setting is `fixedEffort:` on `ClaudeLanguageModel`, shown here with `auth` as your credential and a level that `.opus5_5` accepts.

```swift
let model = ClaudeLanguageModel(name: .opus5_5, auth: auth, fixedEffort: .xhigh)
```